**Subscription requirement for Claude Code in the desktop app**

The Claude Code desktop quickstart, which covers installing the Claude desktop app and starting a first session in its Code tab, assumes a paid Claude subscription. Five plans qualify: Pro, Max, Ultra, Team, and Enterprise. An Anthropic Console API key or a third-party provider does not follow this standard path. Those setups come under a separate exception for the desktop app within the rules on features that require a Claude subscription.